An executive assistant, Noor, reported something odd after an app update: Claude now looks through her manager's shared calendar without asking first, where it used to show a prompt. Her firm runs Claude Desktop on a third-party (3P) deployment with the built-in Microsoft 365 connector and no `toolPolicy`, the per-tool permission setting.

Nothing is broken. With no policy set, Claude Desktop 20.3155.0 or later uses the Microsoft 365 connector's read-only tools without asking the user in the Claude tab. A related change concerns tools that modify data: in Claude Desktop 20.12914.0 or later, approvals for most Microsoft 365 write tools can last longer. If the firm prefers a prompt each time, its administrator can set a tool to `"ask"` in the entry's `toolPolicy`, and Claude then asks before every call to it.